**The Docker Compose copy command for renewed MCP tunnel certificates**

This `cp` command installs a renewed, self-issued server certificate on a Docker Compose install of a Claude Enterprise MCP tunnel:

```bash
sudo cp /path/to/tls.key data/tls.key && sudo cp /path/to/tls.crt data/tls.crt
```

Run it from the install's deployment directory, and change `/path/to` to the directory where the new files are. It overwrites the old key and certificate. Don't substitute `mv` or `install`, because a file replaced by either one goes unseen by the proxy.